Assistant message prefill, where the final entry in `messages` is an assistant turn supplied by your code, is unsupported on Claude Sonnet 5.6. The Messages API responds with a 400 error:

```text
This model does not support assistant message prefill. The conversation must end with a user message.
```

Projects migrating from Claude Sonnet 4.5, Claude Sonnet 4 or Claude Haiku 4.5 should treat this as a breaking change and replace each prefill according to its purpose.